**One Terraform change instead of enabling Claude channel by channel**

> We have loads of Slack channels, and I'd rather not write a block for each. Shortcut?

Enable Claude Tag (Claude in Slack) at the workspace level. The data source resolves Slack's workspace ID to the `slws_` ID that the resource needs:

```hcl
data "anthropic_beta_claude_tag_slack_workspace" "main" {
  find_one_by = {
    slack_workspace_id = "T01ABCD2EFG"
  }
}

resource "anthropic_beta_claude_tag_slack_workspace" "main" {
  id = data.anthropic_beta_claude_tag_slack_workspace.main.id

  settings = {
    enabled = true
  }
}
```

Claude is then on in every channel that doesn't set its own value. Two cautions: the first apply irreversibly clears stored workspace settings you haven't listed, and for a newly connected workspace you should check the Claude Tag spend limit beforehand. The underlying Claude Tag API is a beta for Claude Enterprise organizations only.